Claude tells the user that the test suite is underway and then stops, making no tool call at all, although the tests haven't finished. An application on the Claude Messages API should not read this as an error or as the end of the task. The call that was marked `status: "running"` is still open, and its outcome is delivered later in a new `user` message. This response is an expected part of async tools.